Workspace notes that Claude Tag took from a Slack channel during its public period remain shared even after access to the channel narrows. The channel keeps its own notes, Claude continues to reply, and the sessions from before the change are archived with their transcripts intact instead of being deleted. These are the effects of switching a public channel to private.